Kenji leads a mobile team and wants a weekly report of which code repositories each Claude Code agent works from by default. His script reads agent update records, but the repository list is empty on most of them, and one URL looks shorter than the one he entered.

Both behaviors are expected in the Compliance API's `ccr_agent_updated` activity, returned by `GET /v1/compliance/activities`. The `default_source_urls` field shows the agent's default repository URLs after the update, and it is populated only when that update changed them, in which case "default_source_urls" appears in `updated_fields`. Each URL is cut down to scheme, host and path, so credentials and query parameters never appear. The list holds at most 100 entries, and the boolean `default_source_urls_truncated` indicates when more were granted. Kenji's script should check that flag before treating the list as complete.